**Our small team spends half its week figuring out why ads did well or badly, looking at what rivals run and writing briefs for the designers. Does the GoMarble plugin for Claude help with that sort of thing?**

According to its Claude marketplace listing, it covers each of those jobs. GoMarble, described there as a paid media agent inside Claude, can diagnose performance and analyze winning creative, which addresses the question of why ads did well or badly. For the work on rivals, the listing says it can research competitor ads. It also names writing creative briefs and building reports among the plugin's tasks.